How many actions can a video editing assistant expose at once? Its plugin system now registers 310 operations, such as trim, crossfade and color match, and the developer wants Claude's input to each one to match its schema.

That calls for strict tool use, part of structured outputs on the Claude API, which is turned on per tool with `strict: true`. A single request can hold at most 256 tools marked that way, so 310 is too many and the assistant has to send a smaller set. This cap is the only explicit limit on schema complexity, although some rules and limits differ on Claude 5.5 and earlier models.

The API restricts complexity because it compiles JSON schemas, and compile time grows with a schema's complexity. Internal limits on compiled size also apply, so staying at or under 256 doesn't guarantee acceptance.